**What makes a good first pilot for Claude Cowork?**

Anthropic's guide "Deploying Claude across your organization" says good candidates fall into one or a few of four categories. The first is high-volume, high-repetition work that happens dozens of times a week in a knowable pattern, such as meeting prep docs or data pulls. The second is information-dense synthesis, where a person serves as the integration layer between systems, as in pipeline reviews, regulatory monitoring and quarterly financial reports. The third is bottleneck-creating cross-functional work, like legal reviews of marketing blogs or creative briefs, where going faster unblocks everyone downstream. The fourth is work that depends on expertise but still follows a process.